**Q: Got `media_rejected_error` in my Managed Agents session. So my document is corrupted?**

Not necessarily, since the image or document may be fine. In the Claude API's Managed Agents beta, a `session.error` event with the error type `media_rejected_error` means the agent went on without an image or document because a model request was rejected for a cause that has no error type of its own. Content that could not be read has a separate type, `media_processing_failed_error`.

The error object includes `event_id`, `content_index`, `message` and `retry_status`. Both `event_id` (a string) and `content_index` (a number) can be `null`, so your code should allow for that. The agent continued without the media, so its later work did not have that image or document available.